**`claude.ai`, `claude.com` and `assets-proxy.anthropic.com` in Claude Code sign-in**

These three hosts take part when someone signs in to Claude Code with a claude.ai account. `claude.ai` performs account authentication. `claude.com` is the page that opens in the browser and redirects to `claude.ai`; the CLI also reaches it for pre-approved WebFetch documentation lookups. `assets-proxy.anthropic.com` supplies scripts for the claude.ai page where you authorize Claude Code. When a proxy blocks that last host, sign-in can fail with a "Couldn't finish loading" message.